A small shop whose developers use Claude Code on Pro and Max subscriptions has fewer tracking choices than larger customers. The Claude Code Analytics API skips subscription usage, the claude.ai Analytics dashboard needs Team or Enterprise, and the Claude Enterprise Analytics API needs Enterprise. What remains is OpenTelemetry export from Claude Code, which has no plan restriction. Teams that want alerts, metrics of their own design or a real-time view should look at the same OpenTelemetry integration.